Players of an online board-game club ask a rules helper how disputed moves work. Its Java developer wants to build messages piece by piece: a long rulebook marked for reuse, Claude's earlier request to look up a card, and the result of that lookup. She guesses that each piece has its own sub-package and finds none.

In the Claude API Java SDK, the non-beta classes for these pieces, called content blocks, share one package with the caching type. All are imported from `com.anthropic.models.messages`:

```java
import com.anthropic.models.messages.TextBlockParam;
import com.anthropic.models.messages.ContentBlockParam;
import com.anthropic.models.messages.ToolUseBlockParam;
import com.anthropic.models.messages.ToolResultBlockParam;
import com.anthropic.models.messages.CacheControlEphemeral;
```

`CacheControlEphemeral` marks the block to be cached, here the rulebook. These imports go with `client.messages()`. The beta path, `client.beta().messages()`, takes its types from `com.anthropic.models.beta.messages` instead.